"Confirm Event/State Handling" is step 4 of the Video SDK macOS runbook in the partner-built Zoom plugin for Claude. It gives three instructions for a Zoom Video SDK app. Participant state should be keyed by user/session IDs. Subscribe and unsubscribe transitions should be reconciled for video, audio and share streams. Reconnect events and device-change events should be treated as first-class state transitions.